**Questions about the text fields in the Claude Security plugin's `patches.json`**

*Who writes the text, and who writes the files?*
In the Claude Security plugin for Claude Code, the model narrates and decides while a script, `patch_artifacts.py`, writes the files. The patch specification mirrors the plugin's `report-spec.md` in this, so that a model never re-types a diff byte or a confidence claim before it reaches the user.

*Which fields must fit on one line?*
`title`, `summary`, `tests_run` and the `evidence` of each claim are written into the `#` comment header of the patch. The `text` of each attack path becomes one bullet in a note. A line break embedded in any of these is folded to a space.

*Where does longer explanation go?*
It belongs in the note fields, which are markdown body rather than header lines.

*What goes in `summary` and `tests_run`?*
On a `patch_written` unit, `summary` states the root cause and what the change does. `tests_run` quotes the verifier's test commands word for word, such as `python -m pytest tests/ -q (41 passed)`, or says "none possible: …". The same unit lists the verifier's `REVIEWED_PATHS` in `reviewed_paths`, in name-status form such as `M src/export.py`.

*What are the claims?*
There are three: `targeted`, `no_new_vulnerability` and `behaviour_unchanged`. Each has the shape `{state, evidence}`, and `state` is `CONFIDENT`, `NOT_CONFIDENT` or `UNSURE`. A `patch_written` unit has to hold all three. Any other unit holds only the claims the verifier stated, as in this declined one:

```json
"claims": {
  "behaviour_unchanged": { "state": "UNSURE", "evidence": "no test covers the download handler and three callers pass paths I could not trace" }
}
```